**What does StudyFetch offer a university or school as an institution, and had its educator platform launched?**

For academic institutions, StudyFetch offers enterprise-grade security and compliance, with private cloud servers for each institution, according to Anthropic's case study on the company. The case study says this enterprise focus attracted significant interest. As for the educator platform, it had not yet launched when the case study was written: it was described as upcoming, and tens of thousands of teachers were on its waitlist at that time. StudyFetch's learning platform is built on Claude.